An open-source spreadsheet add-on fills columns with JSON that Claude returns in a fixed shape. Users keep opening issues that ask whether it can work through their own cloud account, and the maintainer needs to know which back ends are worth building.

The add-on depends on structured outputs, the Claude Platform feature in which Claude's response follows a JSON schema sent with the request. Its status is stable on the Claude API and also on each of these platforms:

- Amazon Bedrock
- Amazon Bedrock (bedrock-runtime)
- Claude Platform on AWS
- Microsoft Foundry
- Claude Models on Google Cloud (Anthropic managed)
- Claude Models on Google Cloud (Google managed)

Each of the six is therefore a candidate back end, used with a model that supports the feature, such as `claude-sonnet-5-6`.